**Q: I've seen handbook language come back to bite employers. What does claude-for-legal's policy-drafting skill test for once the draft is written?**

The last of the five steps in the employment-legal plugin's `policy-drafting` skill is a cross-check built on three questions:

1. Does the policy conflict with anything already in the handbook?
2. Does it promise more than the company intends to deliver? The skill's reasoning is that a policy is a promise, and courts hold employers to handbook promises.
3. Does it inadvertently create a contract?

On the third, the skill notes that some states treat handbook policies as contractual. It therefore calls for including the standard "this is not a contract" language if the handbook doesn't already have it.